**Streaming and the browser use tool**

Streaming changes little about how arguments reach a client of the Claude API's browser use tool (`browser_toolset_20260801`). For each member call, meaning one browser operation like `navigate`, the full `input` shows up in a single `input_json_delta`, with no fragments to join. Having a complete `input` is still not the signal to act. Let the assistant turn end first, and only then begin running its calls in order against your browser.